**Application Default Credentials for Claude Code**

Application Default Credentials are the Google Cloud credentials Claude Code uses when it calls Claude on Google Cloud (Google managed). Each person signs in to them for their own account:

```bash
gcloud auth application-default login
```

This sign-in is separate from the login of the gcloud CLI, Google Cloud's command-line tool, which is done with `gcloud auth login` or `gcloud init`. Signing in the CLI does not replace it.